`/code-modernization:modernize-verify` is the command after which the code-modernization plugin's live progress pane shows verdicts. Each built module then carries one chip in the module list and one mark on its map tile, reading `PROVEN`, `PARTLY PROVEN` or `NOT PROVEN` according to `analysis/<system>/VERIFICATION.json`. A module marked `NOT PROVEN` or `PARTLY PROVEN` gives its first reason in a single line. An uplift, the same-stack upgrade, has one verdict that covers the whole upgrade.